A publishing command used by a chain of climbing gyms prints "rename your plugin" for every naming clash. One author renamed hers three times and still could not publish.

The Plugins API for Claude Enterprise has two name-conflict codes, and both come with status `409`. They are told apart by `error.details.error_code`:

- `plugin_name_taken` means the marketplace already holds the plugin name. `details.plugin_id` is the plugin that holds it.
- `skill_name_taken` means the plugin is in the library marketplace and one of its skills has the name of an organization skill. `details.skill_name` names that skill.

The author was hitting the second code, which renaming the plugin does not address. The command should branch on `error_code` and print the matching detail. It should not treat every `409` as a naming clash either, since a scan still `processing` or a conflicting upload in progress also returns it.